A ticketing startup upgrades its cluster software through Argo CD. The engineer responsible for the link between claude.ai and the internal seat-map MCP server has heard that Anthropic signs its releases, and assumes a successful sync proves the release is authentic.

It proves nothing about signatures. For Claude Enterprise MCP tunnels, Anthropic's release workflow signs the Helm chart and both images: `tunnel-gateway`, which is the proxy, and `tunnel-client`. However, Helm, Argo CD, and Docker don't check those signatures.

The engineer has to perform the check himself with cosign 3 or later, verifying both the signature and the provenance of all three artifacts. This applies before every install and every upgrade, so a check done at the first deployment doesn't cover next month's upgrade.